A monitoring script for Claude Managed Agents (beta) may need to alert on broken cron jobs while ignoring those that were stopped on purpose. A paused scheduled deployment carries the distinction itself. If its environment was archived, for instance, the trigger records a failed run whose `error.type` is `environment_archived_error`, and that same string appears at `paused_reason.error.type` on the deployment. If someone called `client.beta.deployments.pause(id)`, the deployment shows `{"type": "manual"}` instead. The field for the script to read in both cases is `paused_reason`.